**Q: Writing a cleanup runbook for MCP tunnel setup tokens in Claude Enterprise. We run both Helm and Docker Compose installs. What differs?**

Helm has one extra step at the start. If you stored a setup token for the install, delete its Secret first:

```bash
kubectl -n mcp-tunnel delete secret tunnel-setup
```

Substitute the install's own name for `mcp-tunnel` when it has a different one. Docker Compose installs skip the Secret and this command entirely.

Make the runbook clear that removing the Secret doesn't revoke anything. On both platforms, an Owner still has to revoke the token under **Setup tokens** on the tunnel's page. Until that happens or the token expires, its holder can add or revoke a certificate authority on the tunnel.